`client.messages().createStreaming(params)` combined with `MessageAccumulator` forms the complete streaming pattern of the Anthropic Java SDK. Here `params` is a `MessageCreateParams`, the pipeline prints Claude's text as it arrives, and the accumulator assembles the final message from the same events.

```java
MessageAccumulator accumulator = MessageAccumulator.create();
try (StreamResponse<RawMessageStreamEvent> streamResponse = client.messages().createStreaming(params)) {
    streamResponse.stream()
        .peek(accumulator::accumulate)
        .flatMap(event -> event.contentBlockDelta().stream())
        .flatMap(deltaEvent -> deltaEvent.delta().text().stream())
        .forEach(textDelta -> System.out.print(textDelta.text()));
}
Message message = accumulator.message();
```

The final line throws unless the stream was read to its end.